A team building a voice ordering assistant for drive-through restaurants wants Claude's replies to arrive sooner. They have a fixed eval (a set of test cases with a grader) and have been hill-climbing on it: changing one thing, rerunning the eval, and keeping what helps. One round swapped the model and another lowered `effort`, and after several rounds they still can't say which mix is fastest at acceptable quality.

When cutting latency is the goal, a dedicated latency search fits better than one change per round. It works in two stages. The team first measures model, effort and thinking together, as combined configurations. They then take the best of those configurations and try the remaining changes in combination on top of them. A loop limited to a single change per round can't test combinations in this way.